Late on a deadline evening, a senior analyst wonders whether a 26-page draft on a new stock, with a few charts still described in words, could go out anyway. The quality checklist in the initiating-coverage skill, part of the equity-research plugin in Anthropic's anthropics/financial-services repository, says it should not. Under "CRITICAL DO NOT DELIVER IF", four shortfalls in the Word (DOCX) report are each marked "INCOMPLETE": fewer than 30 pages, fewer than 25 embedded charts, fewer than 12 comprehensive tables, and fewer than 10,000 words. Having no XLS financial model, the Excel workbook that accompanies the report, is marked "MISSING DELIVERABLE". Charts that are text descriptions rather than actual PNG/JPG files are marked "MAJOR FAILURE". His draft fails twice, once on page count and once on the described charts.